The cold-start-interview skill in Anthropic's commercial-legal plugin (anthropics/claude-for-legal) states its purpose as learning how the particular team does commercial contracts, "not how commercial contracts are done in the abstract." It says the lawyer should leave feeling they "just onboarded a sharp new paralegal who asked exactly the right questions." The lawyer should never see a YAML config file, and should instead see a document about their team that they can edit in plain English.